Omar's Zoom bot once spent several minutes repeating a join call that had a bad parameter and was never going to work. He wants it to tell hopeless errors from temporary ones. The Meeting SDK Bot (Linux) guide in the partner-built Zoom plugin (anthropics/knowledge-work-plugins) does this with a function named `shouldRetryJoin`, called when `Join()` returns an error.

```cpp
bool shouldRetryJoin(SDKError err) {
    switch (err) {
        case SDKERR_WRONG_USAGE:
        case SDKERR_INVALID_PARAMETER:
        case SDKERR_MODULE_LOAD_FAILED:
            return false;  // Configuration errors, don't retry

        case SDKERR_NETWORK_ERROR:
        case SDKERR_SERVICE_FAILED:
            return true;   // Network/server issues, retry

        default:
            return true;   // Unknown error, retry to be safe
    }
}
```

The three configuration errors end the attempt loop immediately. Network and server problems are retried. Any error code not listed is also retried, to be safe. With this check, Omar's bad parameter, reported as `SDKERR_INVALID_PARAMETER`, would stop the bot on the first attempt.